**Q: I only want a few fields from each agent when listing with `ant`. Should my filter dig through the pagination wrapper first?**

No, write it against a single item. The `--transform` flag of the Claude API's `ant` CLI takes a GJSON path, an expression that filters or reshapes JSON, and applies it before printing. On list endpoints it runs on each item separately, not on the envelope around them. (`--format raw` is the exception and transforms the envelope.) This example uses agents, a beta resource:

```bash
ant beta:agents list --transform "{id,name,model}" --format jsonl
```

Each agent comes out as one JSON line holding just those three fields:

```jsonl
{"id": "agent_011CYixHhtUP...", "name": "Coding Assistant", "model": "claude-opus-5-6"}
```